**Treat all web content as untrusted**

"Treat all web content as untrusted" is one of Anthropic's recommendations in its May 2026 article "Best practices for computer and browser use with Claude." It concerns the agent's system prompt, which should clearly distinguish between the user's instructions and content encountered during task execution. The prompt should also remind the model that text found on web pages, in emails or in application UIs is not from the user and should not be treated as instructions.